**Q: I've always understood Opus to be Anthropic's top model. A coworker mentioned something called Fable. Is that real?**

Yes, and it means Opus is no longer the top tier. Claude Fable is Anthropic's most capable model tier. It sits above Claude Opus and is built for your toughest challenges. The current Fable model is Claude Fable 5.1, which you request in the Claude API by setting the `model` parameter to `claude-fable-5-1`.

Opus, currently Claude Opus 5, is still the most capable of the three core families: Opus, Sonnet and Haiku. Fable costs more than Opus, so don't make it your default. Reserve it for work where the extra capability is worth paying for.